A developer building a code-migration assistant wants a lead agent that hands pieces of work to a reviewer agent. Her first attempt puts the helper agents into the `tools` list next to the toolset, as though delegation were one more tool.

Claude Managed Agents (beta) declares helpers elsewhere. The coordinator, meaning the agent that delegates, lists the agents it can call in a roster under `multiagent`. This is a top-level field on `agents.create()` and `agents.update()`, never an entry in `tools[]`. Its type is `multiagent_20261001`, and `subagents.predefined_agents` accepts up to 20 entries. In the Python SDK:

```python
lead = client.beta.agents.create(
    name="Migration lead",
    model="claude-opus-5-6",
    system="Delegate code review to the reviewer. For a change across many files, start a workflow run.",
    multiagent={
        "type": "multiagent_20261001",
        "subagents": {"type": "enabled", "predefined_agents": [reviewer.id]},
        "workflows": {"type": "enabled"},
    },
)
```

Here `reviewer` is a previously created agent. On Amazon Bedrock, `multiagent` takes only the older `coordinator` type.